**`cleanupPeriodDays` in project and user settings**

`cleanupPeriodDays` governs how long Claude Code keeps sessions. Version 2.1.361, released January 6, 2027, changed its scope: a shorter value in one project's settings stopped shortening how long the sessions of other projects are kept. A user who wants a shorter period across every project sets `cleanupPeriodDays` in `~/.claude/settings.json` instead.